Forwarding a customer's protected health information (PHI) to Claude Platform counts the same as sending your own when the destination workspace has Enterprise Frontier Safeguards (EFS) turned on, and neither is allowed. Having signed a Business Associate Agreement (BAA) doesn't change this, because EFS falls outside that agreement. The service also lacks HIPAA eligibility, so workloads with PHI have to run somewhere other than an EFS workspace.